A marketing agency that wants to run all of its brands by writing plain-language requests to Claude, over a single connection and without opening any dashboard, is the case addressed by a plugin whose Spanish tagline reads "Gestiona todas las marcas de tu agencia desde Claude". In English, the line means managing all of an agency's brands from Claude. The plugin is called Abency, and its Claude marketplace page is claude.com/marketplace/plugins/abency.